**Q: I've copied the template for a new breakout in anthropics/agent-sdk-workshop. Where do the prompt and the tool choices go? I was about to put them in a JSON file in `data/`.**

They belong in `config.py`, not in `data/`. A breakout in the Agent SDK workshop is an agent folder under `02-breakouts/`, and it separates configuration from data. For a breakout named `my-agent`:

- `02-breakouts/my-agent/config.py` is where you pick the agent's tools and write its prompt.
- `02-breakouts/my-agent/data/` holds the breakout's JSON data.

Once you have edited the config and added some JSON, start the breakout with this command:

```bash
./workshop breakout my-agent
```